**Breezy HR MCP: questions and answers for a hiring team**

*What is Breezy HR MCP, and where is it found?*
It is a plugin on the Claude marketplace. Its purpose is to connect Claude to Breezy so that a hiring workflow can be managed in conversation, beginning with the creation of a job and extending to reports on hiring activity.

*What benefit is claimed for it?*
According to its marketplace listing, handling these tasks conversationally "streamlines and simplifies recruiting functions across your hiring team." The claim belongs to the listing.

*Does it retrieve anything besides candidate data?*
Yes. Six of its tools, the named operations that the plugin lists, retrieve other kinds of data. For the company there are `get_company`, `get_company_questionnaire` and `get_company_template`. The hiring pipeline has one tool, `get_pipeline`. Positions have two, `get_position` and `get_position_custom_attributes`.

*Which listed tool names refer to positions?*
Three do. The two retrieval tools just named, `get_position` and `get_position_custom_attributes`, sit alongside `add_position`, which belongs to the tools for adding records.

*Are webhooks covered?*
The plugin includes exactly two tools with "webhook" in their names. One creates an endpoint and is called `create_webhook_endpoint`. Its counterpart, `delete_webhook_endpoint`, deletes one.